First-time users who want Claude to build a document, dashboard, prototype or small interactive tool can begin with a one-line request. They fill in the brackets of this template with a description of what they would like shown:

```
Make an artifact that shows [what you want to see].
```

The result is called an artifact. This wording is the starting point that Kevin Martin suggests, for anyone who has never made one, in his December 16, 2026 article "How the Claude Code team uses Artifacts."